The warehouse that Lucía's software serves closes for a week each winter. She wants the agent she rolled out to be put on hold during that week, switched back afterwards, and retired once the client's contract ends. Her draft Rust code tries to do all three through a general edit call.

The Anthropic Rust SDK has a dedicated method for each of these state changes on a Managed Agents deployment, under the beta accessor `client.beta().deployments()`:

| Method | Request |
| --- | --- |
| `pause(DeploymentPauseParams)` | `POST /v1/deployments/{deployment_id}/pause` |
| `unpause(DeploymentUnpauseParams)` | `POST /v1/deployments/{deployment_id}/unpause` |
| `archive(DeploymentArchiveParams)` | `POST /v1/deployments/{deployment_id}/archive` |

The reverse of `pause` is named `unpause`, not resume. All three return a `BetaManagedAgentsDeployment` when awaited, so Lucía can pass each result to the same function that displays the deployment.